**How `budget_tokens` relates to `max_tokens` in extended thinking**

Extended thinking on the Claude API, the deprecated thinking type `"enabled"`, takes a budget for thinking in the field `budget_tokens`. The API validates that number against a floor and a ceiling.

The floor is 1,024 tokens. Any smaller value is refused with a 400 error.

The ceiling depends on interleaving, which is thinking between tool calls. In the ordinary, non-interleaved case the budget has to stay below `max_tokens`. Equality is not allowed: a budget that matches `max_tokens` gets a 400 error, as does one that exceeds it. With interleaving, a single assistant turn can hold several thinking blocks, and the budget spans all of them. For that reason it may be larger than `max_tokens`, and the ceiling becomes the model's context window. A budget above the context window returns a 400 error.

Extended thinking interleaves only with the `interleaved-thinking-2025-05-14` beta. The beta produces interleaving on Claude Opus 4.5, Claude Haiku 4.5, Claude Sonnet 4.5, Claude Opus 4.1, Claude Opus 4, and Claude Sonnet 4.

Validation of the number is separate from enforcement during generation. The budget you set is not enforced: thinking can finish well under it or run past it. The hard limit is `max_tokens`.

| `budget_tokens` | `max_tokens` | Interleaving | Result |
| --- | --- | --- | --- |
| 1,000 | 8,000 | No | 400 error, below the minimum |
| 4,000 | 8,000 | No | Valid |
| 8,000 | 8,000 | No | 400 error, not less than `max_tokens` |
| 10,000 | 8,000 | Yes | Valid when within the context window |